**If-Match and optimistic locking in the fhir-developer skill**

If-Match is the HTTP header that the fhir-developer skill, in Anthropic's Claude for Healthcare plugin, describes for optimistic locking in a FHIR API. The client includes an ETag value in the request, for example:

```
If-Match: W/"1"
```

If that value does not match, the server returns `412 Precondition Failed`. The skill files If-Match under conditional operations, next to If-None-Exist, and notes that 400 is the wrong status for such a mismatch.